A teacher of students with visual impairments asks how a pupil listening through a screen reader will know what a drawn number line shows. In the student template of the `k12-check-for-understanding` skill (Anthropic's `anthropics/k12-teacher-skills` repository), every figure is an inline `<svg>` that carries its meaning in words, because an SVG read back as text otherwise says nothing about its content.

```html
<svg viewBox="0 0 420 110" role="img" aria-labelledby="i1-t i1-d"
     xmlns="http://www.w3.org/2000/svg">
  <title id="i1-t">[what the figure shows, in the terms the item is read in]</title>
  <desc id="i1-d">[enough detail to work the item from this text alone]</desc>
</svg>
```

The `aria-labelledby="i1-t i1-d"` attribute points to both ids, and together with `role="img"` it makes a screen reader announce them. The `<title>` says what the figure shows in the item's own terms. The `<desc>` supplies enough detail to work the item from the text alone.